**At what point does Anthropic get rid of its copy of a prompt when we run EFS on Claude Platform on AWS?**

Promptly after two things have happened: the relevant response has been generated, and the prompts and responses have been written to your bucket. Once both conditions are met, Anthropic deletes them.

This follows from how Enterprise Frontier Safeguards (EFS, in beta) works on Claude Platform on AWS. You bring your own storage and keep the data yourself, under your own access policies and audit logging, so after the write the prompts and responses sit in the bucket in your cloud account.